`thinking_tokens` counts the tokens that Claude used for thinking in a Messages API call. Anthropic's example sweep, which repeated one prompt at every effort level (the setting for Claude's token spend), logged these ranges over three runs on Claude Opus 5.5:

| Effort level | Thinking tokens |
| --- | --- |
| `low` | 14–16 |
| `medium` | 77–97 |
| `high` | 19–116 |
| `xhigh` | 234–275 |
| `max` | 2,958–6,427 |

The numbers describe that prompt on that model, and results elsewhere depend on both.